`logout`, `whoami` and `auth config` are authentication commands of the QuickDesign CLI (`@quickdesign/cli`). `quickdesign logout` deletes the stored token. `quickdesign whoami` reports the active user and the token's expiry, and it performs a live ping. `quickdesign auth config` has four subcommands, `show`, `get`, `set` and `path`, for inspecting or changing the config file. The project's README gives a local development example that points the base URL at localhost:

```bash
quickdesign logout
quickdesign auth config show
quickdesign auth config set baseUrl http://localhost:3001   # local dev
```